The KMS key of a customer-owned Amazon S3 bucket for Enterprise Frontier Safeguards (EFS, in beta) has to stay usable for as long as you keep the bucket. Don't disable it, and don't schedule its deletion. Either action makes writes to the bucket and reads from it start to fail. If someone did disable the key, the fix is to enable it again.